`{"type": "ephemeral"}` is the basic value for the top-level `cache_control` field that enables automatic prompt caching in the Claude Messages API. On its own it selects the default TTL (the lifetime of a cache entry) of 5 minutes, and cache writes are billed at 1.25 times the base input token price. An added `ttl` key extends the lifetime to 1 hour and raises the write price to 2 times base input:

```json
{ "cache_control": { "type": "ephemeral", "ttl": "1h" } }
```